A family-history service lets an agent trace ancestors through a handful of archive websites. The developer has listed those hosts in the sandbox's network settings and is unsure whether the list has any bearing on the agent's web searching and page fetching.

In Claude Managed Agents (beta), the answer depends on the environment's `networking` mode. When networking is `limited`, the `allowed_hosts` list also applies to the `web_search` and `web_fetch` tools, so every archive that the agent should reach with them belongs on that list. With `unrestricted` networking, the environment does not limit the two tools.

Self-hosted environments do not limit them either, and `networking` does not apply there at all. Separately from the environment, the agent toolset can restrict each tool with `allowed_domains` or `blocked_domains`, or turn it off with `enabled: false`.